**Q: Our Claude API agent has a long tool list, and most of the tools are rarely used. Can we keep some out of the prompt until they're needed?**

Set `defer_loading: true` on those tools. A deferred tool is excluded from the initial system prompt and loads on demand when the tool search tool returns a `tool_reference` for it.

All tools support the property except the wait tool. The computer use and browser use toolsets, which each bundle several member tools in one entry, handle it differently: you set `defer_loading` per member inside `configs`, never on the entry, and every enabled member needs the same value. When all enabled members defer, declare a tool search tool that isn't itself deferred in the same request, since only that tool can surface the toolset.